**`managed_auth_mode` on `mcp_server_managed_auth_updated`**

`managed_auth_mode` states who issues the identity assertion presented on members' behalf under an MCP server's enterprise managed authorization (auto-connect). On the `mcp_server_managed_auth_updated` activity in the Claude Compliance API feed (`GET /v1/compliance/activities`), it reflects the mode after the change. "claude" stands for Claude-issued auth, with Claude as the issuer. "sso" stands for IdP-managed auth, with the organization's identity provider as the issuer. The field is recorded whenever managed authorization settings exist, whether or not the feature is enabled, and it is null when the server has no such settings after the change.